# Message Batch capacity: a request count and a size in MB

A Message Batch in Claude's Message Batches API is capped in two ways, by number of requests and by total size. It can contain at most 100,000 Message requests, and it can be at most 256 MB. The limit that is reached first is the one that applies, so staying below one of the two figures is not enough for a batch to fit.